# How to wait for a Message Batch and read its results in Python

A batch sent to Claude through the Message Batches API runs asynchronously, so reading it takes two stages: wait, then collect. These steps follow the Claude Cookbook tutorial of October 8, 2024, which uses the beta namespace of the Anthropic Python SDK.

**1. Poll until processing stops.** A batch's `processing_status` is `'in_progress'` while its requests are being handled and turns to `'ended'` when the work is finished.

```python
import time
import anthropic

client = anthropic.Anthropic()

def monitor_batch(batch_id, polling_interval=5):
    while True:
        batch = client.beta.messages.batches.retrieve(batch_id)
        if batch.processing_status == "ended":
            return batch
        time.sleep(polling_interval)
```

**2. Iterate over the results.** Every result carries the `custom_id` that you assigned to its request, along with a result type of its own.

```python
def process_results(batch_id):
    for result in client.beta.messages.batches.results(batch_id):
        print(result.custom_id, result.result.type)
```

**3. Connect the two, with a status check between them.** Here `complex_batch_id` is the `id` returned when the batch was created.

```python
batch_status = monitor_batch(complex_batch_id)
if batch_status.processing_status == "ended":
    process_results(batch_status.id)
```

Both `monitor_batch` and `process_results` are helpers that you write yourself, not SDK methods; the versions above are shortened from the tutorial's.

**4. Match each answer to its request.** The tutorial's batch, whose code sets the model to `claude-sonnet-5-5`, combined four kinds of request: a plain question, an image to analyze, a request with a system prompt and a multi-turn conversation. The results were labeled `simple-question`, `image-analysis`, `system-prompt` and `multi-turn`, and all four had the type `succeeded`.